**Design note: an activity panel for a TypeScript app built on the Claude Agent SDK**

*Context.* The app lists an agent's tool calls as it works and renders the final JSON in a table. It requests that JSON with `outputFormat`. As a consequence the stream contains a tool the team never defined, `StructuredOutput`, which Claude Code adds so that the agent can submit its answer.

*Decision 1: hide the mechanism.* The panel is meant to show steps the agent chose, so calls named `StructuredOutput` are skipped. Each has two halves. The `tool_use` block has the tool name and carries the agent's object as input. On a match, the `tool_result` block reads `Structured output provided successfully`. Filtering by name catches only the first half, because a `tool_result` has no tool name, just the `tool_use_id` of the call it answers. The panel therefore:

1. records the `id` of every `tool_use` block named `StructuredOutput` and leaves the block out
2. leaves out any `tool_result` whose `tool_use_id` is among the recorded ids

*Decision 2: feed the table from the result message.* A `tool_use` input may be an attempt that did not satisfy the schema, so the table never reads from it. It uses `structured_output`, and only when all four checks pass:

```typescript
import { query } from "@anthropic-ai/claude-agent-sdk";

const schema = {
  type: "object",
  properties: { total_count: { type: "number" } },
  required: ["total_count"]
};

try {
  for await (const message of query({
    prompt: "Count the TODO comments in this codebase",
    options: { outputFormat: { type: "json_schema", schema: schema } }
  })) {
    if (message.type === "result" && message.subtype === "success" && !message.is_error && message.structured_output) {
      console.log(message.structured_output);
    }
  }
} catch (error) {
  console.error(`Session ended with an error: ${error}`);
}
```